To log which tool an agent is calling and what went wrong in a Claude Managed Agents session, PHP code reads two properties from streamed events in the SDK's beta interface. The tool's name sits in `$event->name` when the event is an `agent.tool_use`. An error's text is fetched null-safely through `$event->error?->message`, with `'unknown'` as the default, when the event is a `session.error`.

```php
if ($event->type === 'agent.tool_use') {
    echo "Tool: {$event->name}\n";
} elseif ($event->type === 'session.error') {
    echo 'Error: ' . ($event->error?->message ?? 'unknown') . "\n";
}
```